An operations engineer, Ingrid, lets her maintenance agent work without asking about each action. One integration deploys to production, and she wants its actions reviewed without slowing down everything else.

The TypeScript Agent SDK, v0.3.187 or later, has `setMcpPermissionModeOverride(serverName, mode)` on the `Query` object. It gives one MCP server's tools a stricter permission mode than the session's, and is only available in streaming input mode.

```typescript
await q.setMcpPermissionModeOverride("deploy", "default");
await q.setMcpPermissionModeOverride("deploy", null); // clears the override
```

With `'default'`, Claude Code evaluates the server's tool calls as Manual mode does. With `'auto'`, it routes them through the auto mode classifier, and it rejects the value when the classifier isn't available to the session. The override only takes effect in `bypassPermissions` or `auto` mode, so it never widens what the session allows. An unknown server name yields `{ warning }`, but the override is still stored.